Hallucination, meaning the occasional production of incorrect or misleading responses, is a byproduct of some of the current limitations of frontier Generative AI models. Claude, Anthropic's AI assistant, belongs to that category of models and is subject to those limitations. One example is that Claude might lack training on the most up-to-date information in some subject areas. Another is that it can display convincing quotes with no grounding in fact.